Switching a tool on or off, adding or removing a sub-agent that the agent can delegate work to, and rewriting the system prompt all happen in one place when you work through the Chief of Staff Agent breakout of anthropics/agent-sdk-workshop. Those edits fall into two groups, component selection and the system prompt, and the Python file that serves as the workspace for both is `config.py`.